**Can I pick the exact block where Claude's cached prefix ends?**

*My game-master bot sends a fixed rulebook, campaign notes that I edit weekly, and live player chat. I want to decide what gets cached myself.*

You can, with explicit cache breakpoints. In the Claude Messages API, you attach `cache_control` directly to an individual content block, and the prompt prefix up to and including that block is what gets cached:

```json
{
  "type": "text",
  "text": "Rulebook text goes here.",
  "cache_control": { "type": "ephemeral" }
}
```

This form gives more control than automatic caching, where one top-level field lets the system choose the last cacheable block. Explicit breakpoints suit prompts whose sections change at different frequencies, as yours do, and any case that needs fine-grained control over the cached content. A request has 4 breakpoint slots.